**Release day in the MCP release cycle**

Release day is the last milestone of a Model Context Protocol (MCP) cycle under SEP-3398, a process proposal accepted 2026-10-14. Before the specification is published, Tier 1 SDKs publish stable support, consistent with their existing feature-support commitments. On the day itself, four items are published using the existing release procedures: the dated specification, release notes, implementation and migration guidance, and the SDK readiness summary. Protocol versions retain their date-based format.